**Q: Doing a dependency audit. How do I map older Voyage AI models to their successors, and where can I see whether one is being retired?**

The previous-generation models line up with newer ones like this:

| Previous | Newer |
| --- | --- |
| `voyage-3-large` | `voyage-4-large` |
| `voyage-3.5` | `voyage-4` |
| `voyage-3.5-lite` | `voyage-4-lite` |
| `voyage-code-3` | `voyage-code-4` |
| `rerank-2.5` | `rerank-3` |
| `rerank-2.5-lite` | `rerank-3-lite` |

The first four rows are text embedding models, and the last two are rerankers. For each model's lifecycle status and recommended replacement, read "Model deprecations, lifecycle states, and support" in the MongoDB documentation. These models belong to Voyage AI by MongoDB, since Anthropic has no embedding model of its own.